**Why a session can sit idle without failing**

Suppose you start a Claude Managed Agents (beta) session and send it a task while none of your worker processes is connected. The session doesn't fail; it stays queued until a worker picks it up. That is the expected behavior when the session targets a self-hosted environment (type `self_hosted`), because such an environment holds sessions as work items for workers running on your own hosts to claim.